# Questions and Answers: Spinner Count, `/usage` and `/insights` in Claude Code

**How much has Claude produced in this turn?**
Look at the end of the line beside the spinner while Claude works in the main conversation. In `Deciphering… (10m 27s · ↓ 5.5k tokens)`, the first value is elapsed time and the second is a live, approximate count of the current turn's output so far. The arrow points down while output is arriving or tools are running.

**Why does `/usage` show a different output figure?**
The `Usage by model` figures in the Session block of `/usage` total the entire session. The spinner counts a single turn, so the two won't match.

**Why does verbose mode show yet another number?**
The token count added by verbose mode measures how large your context is. It says nothing about one turn's output.

**Which command explains my habits rather than my token use?**
Run `/insights`. It produces an HTML report on what you work on, where friction occurs (misunderstood requests or buggy code, for instance), and how you could use Claude Code more effectively. It draws on recent sessions from the current machine, and sessions on other devices or on claude.ai are excluded.

**Does `/insights` require a particular plan or provider?**
No. It runs on any plan and with any provider.

**Is an `/insights` run free?**
It isn't. The analysis goes through the same provider and account as your regular sessions, and the tokens it consumes count against your plan or API usage.